**Question:** I have a shortcut saved in the classic side panel of Claude in Chrome. Where do I tell it to run on a recurring basis?

**Answer:** The setting is on the shortcut itself. When you create or edit a shortcut (a saved, repeatable workflow) in the classic side panel, toggle on Schedule. You then choose the frequency, set the date and time, and select which model to use. At the specified time Claude runs the workflow, and it notifies you when the run is done or when it needs your input. It's best to schedule a workflow once it runs reliably. This Schedule toggle applies to shortcuts in the classic side panel; the other route is a scheduled task in Claude Desktop.